**Turning Unified Claude on or off**

Chats and tasks appear together in one view, called Unified Claude, in Claude Desktop on 3P (third-party deployments). One setting governs it in place of three earlier ones: Allow Chat, Advanced file analysis and Allow tasks. Removing the view leaves users with Code alone, and with nothing at all if `isClaudeCodeForDesktopEnabled`, which continues to control Code, has turned that off. The setting is the enum key `desktopHome`, labeled "Desktop home" and added in 1.52386.0, which takes `standard` for on and `off` for off.